**Dimension fields in `usage_report` rows**

`claude_tag_category`, `claude_tag_user_id`, `context_window`, `inference_geo`, `model`, `product`, `rbac_group_id`, `slack_channel_id` and `speed` are the dimension fields on usage rows from `GET /v1/organizations/analytics/usage_report`, the Claude API's legacy Claude Enterprise report (scope `read:analytics`). Each is populated only when that dimension is listed in `group_by[]`, the parameter that breaks each time bucket out by dimension. Sample values are `dm`, `0-200k`, `global`, `claude-opus-5-5`, `chat` and `fast`. Some grouped rows can still be null, such as `model` for code execution. New integrations should use `GET /v1/organizations/analytics/usage`.